# Worked example: auditing an MDM profile for Claude Desktop on 3P

An administrator runs Claude Desktop on 3P (third-party) for developers who have only Code, the surface for writing and running code. The MDM profile carries two values, shown as JSON:

```json
{
  "coworkTabEnabled": false,
  "disableDesktopLocalSessions": true
}
```

**First key.** `coworkTabEnabled` is the boolean "Allow tasks" (default `true`, since 1.9659.0), which lets Claude do longer work such as research, analysis and documents. It is deprecated in favor of `desktopHome` and accepted until December 17, 2026. If it remains after that date, the fleet splits by release. Releases that follow 4.4212 and its hot fixes will ignore it, while earlier ones continue to read it. Developers on the releases that ignore it will get the Claude tab alongside Code unless `desktopHome` is set to off, so the administrator sets `desktopHome` to off.

The administrator also finds a second device profile containing only `coworkTabEnabled`. On releases that ignore the key, a profile made up solely of settings past their deprecation date has no effect, as though it had never been installed.

**Second key.** `disableDesktopLocalSessions` turns off Code sessions that run on the device. The company plans to start delivering configuration from a bootstrap server. Configuration from a bootstrap server or the Admin Console replaces the MDM profile's value for this key even if it omits the key, so the administrator adds `disableDesktopLocalSessions` to the server's configuration.

One team later asks for local sessions back. Delivering `false` is not enough for devices where Claude Code's managed setting of the same name is `true`, because the app's `false` does not undo that value.